**Q: Audit trail for Claude's bash tool: where in the code should the logging go?**

In a single wrapper that every command passes through. With the Claude API's `bash_20250124` tool, your application runs the commands, so it also keeps the record. Write one entry before the command starts and a second after it completes:

```python
import logging

logging.basicConfig(level=logging.INFO, format="%(asctime)s %(message)s")


def execute_and_log(session, command):
    logging.info("command=%r", command)
    output = session.execute_command(command)
    logging.info("output=%r", output[:200])
    return output
```

In this Python example, `session` is your persistent bash session object, and its `execute_command` method returns a command's output. The order matters: because the command is logged first, one that hangs or breaks the session is still on record. The second entry stores the first 200 characters of output.